"Search returns no useful meeting content" is a symptom in the quick fixes table of the zoom-mcp runbook, part of the partner-built Zoom plugin for Claude. The runbook's likely causes are missing Zoom AI Companion features or data that has not been indexed. It suggests enabling Smart Recording and Meeting Summary, widening the search window, or falling back to the `recordings_list` tool.